**How much of the internet does `unrestricted` really open?**

*Short version, please. Claude Managed Agents, cloud environment.*

Nearly all of it. When a cloud environment in Claude Managed Agents (beta) uses `unrestricted` networking, code running in the sandbox can send requests to any host on the internet. The single exception is the set of hosts on a general safety blocklist.

Don't read that blocklist as an allowlist, meaning a list of the only permitted destinations. It places no limit on which other sites the agent reaches, and it has no say over what the agent does once it gets there. If you want to name the permitted destinations yourself, switch the environment to `limited` networking and put those hosts in `allowed_hosts`.